Removed seats on a Claude Team plan stay on the plan until it renews. Because the pooled monthly Claude API credit is based on the seats on the plan at the start of each billing month, that credit might be lower after the renewal. For example, dropping one Standard seat from a plan with two Premium seats and two Standard seats takes the pool from $240 USD to $220 USD once the plan has renewed. The pool's $500 USD cap still applies.